The `speed` field, given the value `"fast"` inside an agent's model object, enables fast mode in Claude Managed Agents (beta). With Claude Opus 5.5, the object reads:

```json
{"id": "claude-opus-5-5", "speed": "fast"}
```

Two conditions come with the setting. The chosen model has to support fast mode on Claude Managed Agents, and fast mode is billed at premium pricing.